Detailed steps for building a slide deck are wasted context while an agent is answering an unrelated question. A Claude API agent can hold such guidance in a folder with a `SKILL.md` file, keep just its description in context by default, and have Claude open the whole file once a slide-deck task arrives. Each folder of this kind is a skill, and the feature is Skills.